**Getting an item with the reserved `anthropic-skills` name to load in Claude Code**

Renaming followed by a session restart restores a skill, command or saved workflow that Claude Code refused because its name is `anthropic-skills` or starts with `anthropic-skills:`, names kept for skills synced from claude.ai. Depending on the item, the change is a new folder, file or workflow name, or an edited `name:` line. The debug log lists all refused items when there are several. At startup, Claude Code identifies the first one, adding a count like `· 2 more` for others, in a notice such as `Not loaded: rename .claude/skills/anthropic-skills, then restart`.